**How the Compliance API behaves for a linked Console organization with Enterprise Frontier Safeguards**

A Claude Enterprise tenant has one parent organization, which centralizes identity, SSO and SCIM, and a set of linked organizations beneath it that carry the workloads. A linked Claude Console organization gets the Compliance API by a route of its own: accepting the Enterprise Frontier Safeguards (EFS) and Enterprise Data Controls terms. On acceptance, the Compliance API switches on and begins recording that organization's activity. The change is local. Neither the parent nor any sibling organization is enabled by it, and the accepting organization has no way to switch the API off on its own.

What the organization can do next depends on the parent. As long as the parent's Compliance API is off, four features work, and each requires a credential restricted to the linked organization:

| Feature | Endpoints |
| --- | --- |
| Activity Feed, with Access Transparency events | `GET /v1/compliance/activities` |
| Transparency log | Everything under `/v1/compliance/transparency_log/` |
| Safety Cases and Safety Notices | Everything under `/v1/compliance/review/cases` and `/v1/compliance/review/notices` |
| Flagged messages | `GET /v1/compliance/review/items/{item_id}` |

The record also has a gap during this period. Events that belong to the parent, such as the sign-ins and group changes of the linked organization's members, are not recorded.

Enabling the Compliance API at the parent changes the picture. Recording begins for all linked organizations, and a key for the parent organization becomes able to read the EFS organization's activities. That access reaches back to activities recorded before the parent enabled the API.